Streaming and non-streaming requests part ways when a refusal hits in the middle of a tool call. On the Claude API with the server-side fallback beta, a non-streaming request that has no schema moves on to the fallback model, which can call tools itself. A stream does not: you get the refusal, possibly with incomplete tool input, and possibly with a token you can use to retry on your own. The condition that stops the streamed retry is an open tool-use block, and it covers client, server and MCP tools alike.